Checking that revenue was recognized at the time the contract terms call for is one of five steps Claude supplies for SOX testing of the revenue cycle. The other four cover approval and authorization of sales orders, evidence of delivery or performance, accuracy of pricing against the contract or price list, and approval and validity of credit memos. Together these make up the Revenue Recognition test template in the sox-testing skill of the finance plugin, from Anthropic's knowledge-work-plugins GitHub repository. Review by qualified financial professionals is expected before any such workpaper enters audit documentation.